Before starting the process that runs an agent's tools for self-hosted Claude Managed Agents, prepare a throwaway container or VM with nothing in it that needs protecting. The reason is that the agent's `bash` tool is an actual shell that inherits the process's permissions and its reach on the network, and the process adds no isolation around it. This holds for both kinds of worker: the `ant beta:worker` command and an SDK worker.